**Quick one: after I switch on a cloud provider in the `anthropic` crate, where does its client come from?**

From a module under `anthropic::platforms`. The Anthropic Rust SDK (in beta) has five Cargo features that add clients for cloud platforms: `bedrock`, `aws`, `vertex`, `google-cloud` and `foundry`. Setup has two steps. Turn on the platform's feature, then import the platform's module. For Claude Models on Google Cloud (Google managed), run `cargo add anthropic --features vertex` and write:

```rust
use anthropic::platforms::vertex;

let client = vertex::ClientBuilder::from_env()
    .region("global")
    .project("my-project")
    .build()?;
```

Feature and module names don't always match. The `bedrock` feature covers two modules, `bedrock_mantle` and `bedrock`, and the `google-cloud` feature's module is `google_cloud`.